List Session Threads, in the Claude API's beta Managed Agents API on Amazon Bedrock, can be called with curl using AWS SigV4 request signing. The `--aws-sigv4` option names the region and the `bedrock` service, `--user` supplies the AWS access key ID and secret access key, and the `x-amz-security-token` header carries the AWS session token.

```bash
curl https://bedrock.$AWS_REGION.amazonaws.com/anthropic/v1/sessions/$SESSION_ID/threads \
    -H 'anthropic-version: 2026-10-21' \
    -H 'anthropic-beta: managed-agents-2026-04-01' \
    --aws-sigv4 "aws:amz:$AWS_REGION:bedrock" \
    --user "$AWS_ACCESS_KEY_ID:$AWS_SECRET_ACCESS_KEY" \
    -H "x-amz-security-token: $AWS_SESSION_TOKEN"
```